For the Recipients part of a DocuSign envelope, the job-post-builder skill in Anthropic's Small Business plugin gives Claude two instructions. The candidate receiving the offer letter is added as a signer with the role "Signer", and Claude asks for the candidate's name and email if they were not already provided. The sender is added as a CC recipient if the user wants a copy, and Claude is told to ask when it is unsure.